**Development prerequisites for the Anthropic Terraform provider**

Go and the Terraform CLI are the two prerequisites for developing the Anthropic Terraform provider in the GitHub repository anthropics/terraform-provider-anthropic. Go can be installed manually by following the instructions at go.dev/doc/install, and the Terraform CLI is available from developer.hashicorp.com/terraform/install. The minimum Go version is whatever the `go` directive in the repository's `go.mod` file specifies.